**A personal plugin that doesn't load in Cowork or Chat**

A person's own plugin can fail to load in Chat or Cowork on a third-party (3P) deployment of Claude Desktop because another plugin shares its name. The rule arrived on 2026-11-24 in v7.37095.0: of two plugins named alike, the personal one is skipped and the app loads just the one located in the system `org-plugins` directory.